The Intuit QuickBooks plugin in Claude, which categorizes transactions, reconciles accounts and manages bills in QuickBooks, is available on all plans in the US. It is offered on two platforms, web and desktop. Anthropic stated this availability in the Claude changelog entry that announced Intuit QuickBooks in Claude.